**Chatting with Claude through an MCP server's tools from a terminal**

To type questions at a prompt, see which tools get executed and receive Claude's answers, a developer needs a program that sits between Claude and a Model Context Protocol (MCP) server. Before the chat can begin, that program establishes a connection to the specified server and shows the tools on offer. This connect, list and chat sequence is the startup behavior of `client.rb`, the Ruby client in the "Build an MCP client" tutorial.